**Claude Code `/login` says the gateway host is not on a private network**

A developer signing in to Claude apps gateway on AWS may see the Claude Code CLI refuse the host with `Gateway hosts must be on your organization's private network; <host> resolves to the public (or unrecognized) address <ip>`. At least one address behind the gateway's name is public, and the check tolerates none. Even an internal Application Load Balancer causes this when it is dual-stack, since it publishes AAAA records in a public range. Either give developers a different, internal-only DNS name without a public AAAA record, or create the load balancer with `--ip-address-type ipv4`.